Code that attaches a GitHub repository or a file to an existing Claude Managed Agents (beta) session should not look for a `create` method on session resources, because the SDKs name the call differently. In Go, the AddResource operation is `client.Beta.Sessions.Resources.Add`. In Python and in TypeScript, it is `client.beta.sessions.resources.add`. Sessions in self-hosted environments reject `file` and `github_repository` resources.